For models earlier than Claude 4.6, the character in front of the snapshot date depends on which Google Cloud offering receives the request. A hyphen there, as in `claude-haiku-4-5-20251001`, is the plain Claude API ID, which Claude Models on Google Cloud (Anthropic managed) uses. Swapping that hyphen for `@` produces the ID for Claude Models on Google Cloud (Google managed):

```text
claude-haiku-4-5-20251001  ->  claude-haiku-4-5@20251001
```

No such swap applies to Claude 4.6 and later models.